Remote Control is how a Claude Code session on your own machine gets the **Continue in project** option for Projects (public beta). Run this in the session:

```
/remote-control
```

Then, in a browser at claude.ai/code, open the menu on the session's sidebar row and pick from **Move > Continue in project**. **Require trusted devices** must be off for your account, because Claude can't read, from a project, the transcript of a session that connected while it was on. Disconnect and reconnect such a session first. Team and Enterprise plans don't show **Continue in project**.